**`limit`, `page` and `next_page` on List Plugin Marketplaces**

`limit` and `page` are the pagination query parameters of the Claude API's List Plugin Marketplaces endpoint, used by Claude Enterprise organizations. `limit` sets how many items one page holds; it defaults to 20 and accepts 1 through 1000. `page` takes the token from the previous response's `next_page` field and can be at most 2048 characters long. `next_page` itself is either a string or null.

```bash
curl "https://api.anthropic.com/v1/organizations/plugin_marketplaces?limit=100&page=page_MjAyNi0wOS0xNlQxNDowNTowOVo" \
    -H 'anthropic-version: 2026-10-21' \
    -H "Authorization: Bearer $ANTHROPIC_API_KEY"
```